**A Python agent with Claude Code's prompt and your project's conventions**

To have a Python agent start from Claude Code's coding-agent prompt while also seeing the guidelines in a project's CLAUDE.md, two arguments are combined in the Claude Agent SDK. One picks the preset system prompt. The other enables the project level, since CLAUDE.md loading depends on setting sources and not on the preset. They are `system_prompt` and `setting_sources`, both passed to `ClaudeAgentOptions`:

```python
import asyncio

from claude_agent_sdk import query, ClaudeAgentOptions


async def main():
    async for message in query(
        prompt="Add a new React component for user profiles",
        options=ClaudeAgentOptions(
            system_prompt={
                "type": "preset",
                "preset": "claude_code",
            },
            setting_sources=["project"],
        ),
    ):
        print(message)


asyncio.run(main())
```